Performance reviews are one area where several executive committee members at a financial services company turned to Claude; Olga Pirog said they value it for saving time and dealing well with nuance. In the wider HR use case, Claude drafts feedback templates and proposes wording suited to different situations so that managers stay aligned with performance management approaches. Anthropic's case study describes this practice at IG Group.